A logistics company runs a nightly route-planning job that calls the Claude API with a long-lived key pasted into a config file. The team already manages its machine identities in Okta and would like the job to prove who it is there instead.

Workload Identity Federation (WIF) with Okta fits this case. Okta acts as the workload identity provider: it issues OIDC access tokens to an Okta service application through the OAuth 2.0 `client_credentials` grant.

The flow has three steps. First, the route-planning job authenticates to Okta, typically with `private_key_jwt`, which means no shared secret is stored. Second, Okta returns a signed JSON Web Token (JWT). Third, the job exchanges that JWT with Anthropic and receives a short-lived access token for calling the Claude API.